**Activity Feed scope since November 13, 2026**

The Activity Feed in the Compliance API narrowed its coverage of account-level activities on November 13, 2026. It had recorded them for every member. From that date it recorded them only for members whose email address is on a domain verified by the parent organization. The affected activities belong to a member's account and include sign-outs, account deletions, and sign-ins by email link or social login. SSO sign-ins were recorded as before, and entries made before the change remained in the feed.